**Q: We run the self-hosted Agent Proxy for Claude Code inside our own network, so nothing from our sessions leaves the building, right?**

No. The proxy runs in your network, but some data from your sessions' requests still reaches Anthropic, including three kinds:

- **API calls:** model calls, claude.ai connector calls, token redemption, and the session's transcript of what Claude reads and writes.
- **Checks:** descriptions of requests, which the proxy sends to Anthropic before it forwards those requests.
- **Relayed GitHub traffic:** this applies in sessions that use Anthropic-managed git.

Because the transcript covers what Claude reads, content that a session opens or receives in a response can reach Anthropic that way.